A freelance translator remembers telling Claude earlier that a certain agency was slow to pay. Now she is chasing overdue bills and wonders whether that agency will be added to the reminder list because it came up in conversation.

Under the invoice-chase skill in Anthropic's Small Business plugin, an earlier mention is not enough. The skill's rule reads: "No reminder to anyone not in an AR report. Never from memory." AR stands for accounts receivable, the amounts that customers owe, and an AR report can come from a connected source such as the QuickBooks AR aging report or from an AR CSV when nothing is connected.

Claude is told to draft only for customers who appear in such a report. If the agency is listed there, it is eligible for a reminder. If it is absent, the skill directs Claude not to draft one from recollection.